**Q: I'm mapping traffic for our Claude Code runners. What actually flows from a runner to the self-hosted Agent Proxy? I assumed it was only the session's outbound web requests.**

More than that travels on the path from a runner and its session to the proxy:

- The session's requests, and these include its Anthropic API calls.
- HTTPS clones made by a runner that doesn't use Anthropic-managed git.
- By default, the runner's own registration and polling.

A runner is the pod, VM, or container that registers with Anthropic, takes a session, and checks out its repository. The session is the Claude Code process that does the work. Registration and polling through the proxy is the default, and a runner can instead register directly.